# One Day in the Life of a Temporary Upload (Claude Files API, TypeScript)

The Files API keeps uploaded files so that Messages API requests can refer to them by ID. This timeline follows one report uploaded with a 24-hour expiry through the Anthropic TypeScript SDK.

**Monday, 09:00: the upload.** A script stores the PDF and fixes its lifetime in the same call.

```typescript
import Anthropic, { toFile } from "@anthropic-ai/sdk";
import fs from "fs";

const client = new Anthropic();

const temporary = await client.files.upload({
  file: await toFile(fs.createReadStream("report.pdf"), undefined, {
    type: "application/pdf",
  }),
  expires_in_seconds: 86400,
});
console.log(`Expires at: ${temporary.expires_at}`);
```

Three fields come back on the returned object. `id` is the value that later requests pass as `file_id`, `size_bytes` is the size in bytes, and `expires_at` tells when the file expires. Nothing is billed yet, because upload, list and delete are free operations.

**Monday, 11:30: first use.** A message references `temporary.id`. Charges begin here, since file content that a message uses is billed as input tokens.

**Monday, 17:00: a change of plan.** The team now wants the report available all week. The existing file cannot be extended, because the expiry is set at upload and can't be changed afterward. A new upload could carry a longer value: `expires_in_seconds` accepts any whole number from 3,600 (1 hour) to 7,776,000 (90 days).

**Tuesday, 09:00: expiry.** The 86,400 seconds were counted from the upload, so Monday's use of the file did not move the deadline.

**Tuesday, 09:05: a late request.** A message that still names the first file's ID fails, as any message referencing an expired file does. That failure should not be read as proof that the data is gone, because expiry is not a guaranteed-deletion control for data handling.